When Dmitri tried to describe his furniture workshop for a hiring ad, he ended up with two paragraphs of lofty phrases that said little. He wants to know how much to write and what to include. The job-post-builder skill in Anthropic's Small Business plugin answers this in its Job Post Structure Guide, the reference file Claude follows for job posts. The About the Company section should run 3–4 sentences and be brief, honest and specific. It covers three questions: what the company does, whom it serves, and why it matters. Buzzwords are to be avoided. If the company has a notable milestone, such as funding, a growth rate or customer names, one sentence about it belongs here, because the guide says it earns trust. Dmitri would include that sentence only if his workshop has such a milestone.